When work in the Anthropic SDK for Go has to outlive cancellation, it gets its context this way:

```go
context.WithoutCancel(ctx)
```

Reaching for `context.Background()` or `context.TODO()` inside a function that already has a `ctx` is reported as Important. Outside tests, waiting is done with a timer in a `select` containing `case <-ctx.Done()` rather than with `time.Sleep`, and channel sends likewise sit in a `select` alongside `ctx.Done()`. These requirements are among the repository's own rules in the anthropic-sdk-go `REVIEW.md`.